An answer that depends on details scattered through a very large knowledge base might keep a customer waiting while a human agent looks things up and checks several sources. Claude can pull those details, process them and merge them quickly. If a support operation faces this situation, it matches an indicator for employing Claude that Anthropic's customer support agent guide calls the need for quick information synthesis.